Two IT administrators compare notes over lunch. One manages a design agency on a Claude Team plan, the other a manufacturer on a Claude Enterprise plan. Each wants to know whether Claude can already join their staff's Google Meet calls, and whether that includes calls with clients.

The answer differs by plan. Claude Meetings, the beta feature that brings Claude into Google Meet calls, involves two settings: the feature itself, and joining calls with outside guests. On Team plans, both are on by default, and an Owner can turn either one off. On Enterprise plans, an Owner has to turn each one on. So the agency can ask an Owner to switch off guest calls while keeping the feature, and the manufacturer needs an Owner to enable Claude Meetings and, separately, guest calls.